A support lead compares the chat list in a teammate's demo with the sessions shown in the Console and notices that the labels match, though nobody ever typed a name for a chat.

The demo is built on the Chat SDK × Claude Managed Agents quickstart in anthropics/claude-quickstarts, where the first message of a fresh conversation doubles as its title. That text travels as message metadata from `useChat`, the hook behind the browser chat. The bridge, which connects the chat handler to Managed Agents, then writes it onto the session with `sessions.update()`.

The labels agree because the title lives on the session itself. The quickstart's sidebar is simply a list of Managed Agents sessions, so the sidebar and the Console show the same description of what the chat is about.